Resending the same authorization code is the right fix in one specific failure of signing in with Claude, a Beta Service. The sequence is this: the person approves a request that includes the `offline_access` scope, the app's **Offline access** setting is then disabled, and the code exchange is refused. The code remains unspent, so after the setting is re-enabled it can be exchanged until it expires. This refusal arrives as `unauthorized_client`. The same error on a code exchange with a different cause is a matter for the Anthropic account team.